A school librarian far from any tech hub understands a problem in her work very well but doubts that she could turn the insight into software. Paula Vásquez-Henríquez, who built the student IDE Maieutic for Anthropic's Built with Opus 4.7 Claude Code hackathon, said the week showed her that the gap between understanding a problem and shipping a tool for it has collapsed. "I'm an educator in Concepción, Chile, not Silicon Valley," she said. "The people closest to real problems can now build for them directly."

Her advice to other builders was "Think before you build." As of Anthropic's June 15, 2026 article on the winners, researchers at the University of Houston had reached out to her about co-authoring a paper, and she was putting her prize credits toward developing Maieutic further.